**`claude setup-token` tokens and the `usage_report` field**

A token from `claude setup-token`, passed as `CLAUDE_CODE_OAUTH_TOKEN`, doesn't by default qualify a TypeScript Agent SDK session for `usage_report`. That field (Agent SDK v0.3.273 or later) is the structured copy of the `/usage` report that Claude Code attaches to the assistant message answering a `/usage` prompt. The token falls short because it carries only the `user:inference` scope. Such a session still receives the report as text in `message.content`, which is the fallback to read.